Analytics Chat and the Analytics API are two tools for managing costs in Claude Enterprise, and each has its own job. Analytics Chat gives answers about costs in natural language, which Anthropic also calls "plain-English cost answers." The Analytics API provides usage and cost reporting. Both belong to the lightweight cost-control setup that Anthropic presents in its webinar "Scaling Claude with Cost Controls."